Starting and stopping a workspace's spans to a telemetry destination can both be done by the same Claude API request. To stop spans from a workspace that sits on an `include` list, remove it from that list. To start spans from a workspace that sits on an `exclude` list, remove it from that list. Either change is made with the Remove a Telemetry Destination Workspace endpoint, `DELETE /v1/organizations/telemetry_destinations/{destination_id}/workspaces/{workspace_id}`, so check whether the destination is under `include` or `exclude` before sending the request.